An administrator at a logistics company, Amara, published the corporate brand for everyone's slide decks, yet one laptop doesn't show it. She searches `main.log` in the app's logs folder for the plugin's name and gets no matches at all.

For a design system (brand templates that Claude follows in designs and slides) in Claude Desktop on third-party (3P), a log with no line for the plugin leaves three things to check:

1. The spelling of `plugin@marketplace`, which combines both names from marketplace.json:

```json
{
  "artifactsDesignSystemPlugins": [
    "acme-design-system@acme-brands"
  ]
}
```

2. Whether that computer can fetch the repository.
3. Whether Artifacts is on, together with Design, Slides, or both.

If Amara corrects a typo in the list of design systems, the laptop's user sees the new list after restarting Claude Desktop.